`limit` is an optional numeric query parameter of the Claude Compliance API endpoint `GET /v1/compliance/apps/code/artifacts`. It sets the maximum number of results in a response. The default is 20, the minimum is 1 and the maximum is 100. Because it is a ceiling, a page may contain fewer Artifacts, or none, while `next_page` is still set.

```bash
curl "https://api.anthropic.com/v1/compliance/apps/code/artifacts?limit=100" \
    -H 'anthropic-version: 2026-10-21' \
    -H "Authorization: Bearer $ANTHROPIC_COMPLIANCE_API_KEY"
```